**Q: My understanding is that when a customer's date is impossible, quote-build offers an alternative date instead of only flagging the problem. True?**

True. The quote-build skill in the Claude for Manufacturing plugin tells Claude to state that the requested date cannot be met and then give the earliest date that can. Its reasoning is that silently promising an impossible date is the failure this step exists to prevent, whereas a realistic alternative gives the estimator a commercial conversation they can actually have.

In the skill's worked example, 3 November is not achievable because Cell B is loaded to 92% through late October and the 6061-T6 has a four-week lead time with no order placed. The reply offers 21 November as the earliest defensible date, assuming material is ordered this week.